**I assumed an MCP interest group only talks. Does the Agents one build anything?**

It does build, within limits. The Agents Interest Group of the Model Context Protocol (MCP) develops narrowly scoped proofs of concept where they help settle a decision: whether to introduce an Agents Extension, evolve Tasks, or rely on existing MCP primitives. Prototypes also act as a check on proposals. Any proposed agent protocol surface is evaluated through prototypes and implementation feedback before it is advanced. One example listed in the group's charter is a two-level agent definition proof of concept, marked In Progress. Building general-purpose agent frameworks and runtimes remains out of scope.